Members of a Claude Enterprise organization who want Claude to coordinate work across threads need the new version of projects, which a custom role grants through the capability named Projects (beta). Making a project available to everyone in the organization is a different permission, called Public projects. Sharing isn't possible for projects in the new beta version.